A procurement manager at a hotel group has heard that colleagues ask Claude about company usage by typing questions, and he wonders whether he must request some extra permission first. The feature he has heard about is analytics chat, and two conditions govern it. His organization must be on the Enterprise plan, and his account must have the same permissions that the rest of the analytics dashboard requires. A quick check settles the second point: he clicks his name in the lower-left corner of Claude and selects "Analytics." Anyone who can already see the All activity view under Analytics has access to analytics chat, so if that view appears for him, he can open the "Analytics Chat" tab and start asking.